**Q: So the `/pre-meeting` Executive Summary won't label a number "good" or "bad". Have I got that right?**

Yes. The template used by the `/pre-meeting` skill in Anthropic's Claude for Financial Advisors plugin has the Executive Summary describe each figure as within or outside a reference, and never as good or bad. The reference is the yardstick named in the prep document's Data Note, the block that records what the figures were drawn from and compared against. An assigned model with its name and as-of date is one example. Where the household has no such reference, the summary says "no stated reference on file".